Server-side preparation for a downgrade to 0.17.0 is done at a fleet-fueling app, but the services that call the agent servers haven't been touched. They still opt in to a beta that the team adopted with the newer version, and the older servers might turn it down.

Self-hosted Claude Managed Agents 0.17.0 and earlier can refuse the `self-hosted-2026-12-01` beta. When returning to one of those releases, remove that beta from the clients, and make the change while the clients are stopped.

The app's rollback plan therefore needs a client-side item: list every client that uses `self-hosted-2026-12-01` and take it out during the stop. This depends on the release being returned to, so it belongs in the plan for a redeploy of the old release as well as for a restore of the database backup.